Handling customer data, processing payments or selling into regulated industries brings compliance requirements that a prototype did not face. For that reason, a startup should run a systematic review of security and compliance ahead of production scale and count each finding as a mandatory fix, not an optional one. This is Anthropic's Launch stage advice in "The Founder's Playbook: Building an AI-Native Startup."